Two days into a prototype, a podcast-hosting company's engineers plan to start `ant beta:worker` on their own machines so that a show-notes agent can run commands next to their audio archive. Their access to Claude is through Claude Models on Google Cloud (Anthropic managed).

The self-hosted environment type of Claude Managed Agents (beta) is supported on that platform, with one condition: the company writes the worker, the process that picks up work and executes tools. None of the pre-built workers support this platform. That rules out `ant beta:worker` along with the SDK helpers for Python, TypeScript and Go.

Their own worker calls the Environments Work endpoints directly; the reference is at `https://platform.claude.com/docs/en/api/beta/environments/work.md`. It authenticates with Google Cloud credentials holding `roles/claude.user` on the project, because Console-generated environment keys do not work there.